**Review notes on an agent eval harness**

These comments review a harness that evaluates a coding agent built on the Claude API. The harness reuses one working directory for all trials, iterates over an unordered collection of files when building prompts, and caps the agent at a small number of steps.

**Shared working directory.** Consider giving each (case, rep) pair, meaning each repetition of each case, its own clean environment. Leftover files and git history let the agent pick up hints from an earlier run, and so can old rows, env vars or cached results. One case's side effects can also alter another's score, which makes the outcome depend on run order.

**Unordered iteration.** The file order reaches the model, adding variance between runs that has nothing to do with the agent. Sorting fixes it. The same pass should cover unseeded randomness, timestamp-dependent paths and any stochastic simulator lacking a fixed seed, and should confirm that sampling parameters are the ones intended for production.

**Cases that every variant fails.** Verify that the dependencies, fixtures and services they need are available. If a missing package is the cause, the case measures the environment and not the model. If the gap is a deliberate obstacle, it can stay.

**Step cap.** A tight step budget looks like weak capability from outside, as do a missing tool, a retry policy that gives up early and a template that drops context. Rerunning with the same model and a different budget would help attribute the failures to the right layer.

**Token limits.** Please compare the longest prompt and longest plausible correct answer with the context window and `max_tokens`. A cutoff should appear as `status: truncated`, never as a wrong answer.